**What steps does `/build-dashboard` go through?**

The `/build-dashboard` skill in Anthropic's Data Analyst plugin (anthropics/knowledge-work-plugins) lays out a seven-step workflow for Claude:

1. Understand the dashboard requirements.
2. Gather the data.
3. Design the dashboard layout.
4. Build the HTML dashboard.
5. Implement chart types.
6. Add interactivity.
7. Save and open the file.

The first three steps come before the HTML is built, so requirements, data and layout are settled ahead of the file itself. Charts and interactive features such as filters follow the build step, and the workflow ends with the dashboard saved as an HTML file and opened in the browser.